`assessment["violation"]` controls what `moderate_message`, Anthropic's Python content moderation example for the Claude API, hands back to its caller. `assessment` is Claude's parsed JSON verdict. The categories and explanation are looked up with `.get` only if the flag is true, and otherwise the function substitutes `[]` and `None`:

```python
contains_violation = assessment["violation"]

violated_categories = assessment.get("categories", []) if contains_violation else []
explanation = assessment.get("explanation") if contains_violation else None

return contains_violation, violated_categories, explanation
```

The return value always has those three parts in that order.